**The `send()` helper and `max_retries=100`**

`send()` is the function through which the Python reference client for Claude Managed Agents async tools delivers every answer to a tool call: both `user.tool_confirmation` events and `user.custom_tool_result` events. It sets `max_retries=100` through `with_options` before calling `beta.sessions.events.send`. The extra retries exist because a tool call waits until it has an answer.

```python
def send(reply) -> None:
    client.with_options(max_retries=100).beta.sessions.events.send(session.id, events=[reply])
```